**I've been adjusting the methods on our Claude Tag domain entries with small partial updates. Can I turn an allow entry into a block entry with an equally minimal request?**

Expect to send more. A domain entry in a Claude Tag Bundle has an action, either allow or block, and match fields that decide which of Claude's network requests it applies to. In the Claude Tag API (beta, limited to Claude Enterprise organizations), an update that only changes the matching can be small, such as a new `methods` list, since omitted fields keep their values. Switching an entry from allow to block, or from block to allow, is also done through an update, but it requires more fields than a matching-only change does.